**`compliance-tracker.yaml` in the entity-compliance skill**

`compliance-tracker.yaml` is the file where the entity-compliance skill records company entities and their filing deadlines. The skill belongs to the corporate-legal plugin in Anthropic's claude-for-legal repository. The file lives at `~/.claude/plugins/config/claude-for-legal/corporate-legal/entities/compliance-tracker.yaml`. Its header comments give the generation and update dates and warn that deadlines are reference only:

```yaml
# Entity Compliance Tracker
# Generated: [date]
# Last updated: [date]
# Disclaimer: deadlines are reference only — confirm with registered agent or Secretary of State
```